**I'm new to Claude Platform on AWS. Can any company just enable Enterprise Frontier Safeguards, and could we pass it along to our own customers?**

Access is limited to eligible organizations. Enterprise Frontier Safeguards (EFS) is in beta, and if Anthropic has not yet approved your organization, your first step is to apply for it.

As for your customers, the default answer is no. EFS is restricted to your organization's internal use. The exception is when Anthropic approves your company to offer EFS to its customers. Without that approval, plan your EFS workspaces around your organization's own internal use.